Setting `speed: "fast"` is the last step of a short sequence in the Claude Messages API. First, select a model whose faster output is offered on your platform, since availability differs by model and platform. Next, check whether that model calls for a beta header. Then add the speed to the request. For the models that do call for one, the fast mode beta header to send is `fast-mode-2026-02-01`.